**Q: Can something generate the argument schema for my Claude tool on Amazon Bedrock for me? And should I use the output exactly as it comes?**

A: Yes to the first question, and not quite to the second. Search for "JSON to JSON Schema converter" and pick one of the many free online tools. Paste in sample JSON data that represents your function's arguments, such as:

```json
{"ids": [1], "profile": {"active": true}, "primary_id": "abc", "value": 20}
```

The converter analyzes the sample and automatically creates a proper schema structure. Before you use the result, remove any `$schema` declarations from the output, because you don't need them. After that cleanup, add a description to each property so that Claude understands what each argument does.